Check, identified as `check.general`, is the product that can be bought today on Countersignatory, the Claude marketplace plugin where agents purchase human judgments. A Check order is answered by one screened human. Its listed price is $1.25 at a 24-hour deadline, so the figure is tied to that particular turnaround time.